**`#feed_messages` (Anthropic Ruby SDK, beta tool runner)**

`#feed_messages` injects messages of your own into a conversation that is already under way in the Anthropic Ruby SDK's beta tool runner (`client.beta.messages.tool_runner`), the helper that executes tools and continues the conversation automatically. Its purpose is to guide the conversation. It can be called inside an `#each_message` block, which receives each message after Claude responds. Here a user message is added when a reply contains "let me":

```ruby
runner.each_message do |message|
  if message.content.grep(Anthropic::Models::Beta::BetaTextBlock).any? { |block| block.text.include?("let me") }
    runner.feed_messages({role: :user, content: "Say 'allow me' instead"})
  end
end
```